**What goes into the `anthropic-beta` header when listing memories**

Three things make up the `anthropic-beta` header when the Anthropic Terraform provider lists a memory store. The first is `managed-agents-2026-04-01`, which goes out with every request whether or not it is configured. The second is the provider's own `betas`. The third, for extra values on this listing, is a list of strings supplied through the optional `betas` argument of the `anthropic_beta_bedrock_memories` data source.